**How the Claude for Manufacturing custom-connector skill sets up access**

Claude for Manufacturing is a plugin in Anthropic's claude-plugins-official repository on GitHub. Its README describes it as a reference implementation that is not actively maintained or monitored. One of its skills, custom-connector, deals with building connectors, the links through which the plugin's other skills reach a plant's systems. A reference file in that skill, `credentials-and-failure-modes.md`, sets rules for the access a connector receives.

The first rule concerns scope. A connector gets the narrowest scope that does the job, which means read-only access by default. Write access is allowed only when a write is genuinely required and has been approved for a stated, current need. The file specifically rejects "might be useful later" as grounds for it.

The second rule concerns identity. The connector runs under a dedicated integration user, never under a person's own login. Access tied to an individual stops working the day that person changes roles or leaves, usually at the worst possible moment. It also cannot be revoked without locking the person out of everything else they reach with the same login.

The third rule concerns the kind of secret. Only tokens and OAuth are acceptable, and passwords are ruled out. The skill's argument is that a password is a standing secret with no expiry and no scope. A token, by contrast, can be scoped, rotated and revoked while leaving the rest of the account's abilities untouched.

The fourth rule concerns timing. Claude is told to state plainly what the connector will be able to reach before it is created, not after. The customer's admin grants access on the strength of that description, and a plant that later finds the scope was broader than expected stops trusting the next connector request.